**Keeping a shell's region out of the AgentCore runtime**

To stop an exported shell `AWS_REGION` from being baked into the runtime of the long-horizon coding agent demo, LEARNINGS.md in `anthropics/riv2025-long-horizon-coding-agent-demo` gives two options. Either name the region on the command line or clear the variable so the Makefile `?=` default applies.

```bash
make update-runtime-env AWS_REGION=<REGION>
```

```bash
unset AWS_REGION
```

The deeper change, still marked as needed, separates the runtime's region from the shell by having the Makefile write `"AWS_REGION": "$(CF_REGION)"` in place of `$(AWS_REGION)`, drawing on the internal, non-exported variable `CF_REGION`.